`#to_h`, `#deep_to_h`, `#to_json` and `#to_yaml` are conversion helpers on parameter and response objects in the Anthropic Ruby SDK. They are inherited from `Anthropic::Internal::Type::BaseModel`. The same base class defines equality structurally, so `==` returns true for two API responses that hold the same values, and it enables pretty-printing of instances as well as of the classes themselves.

```ruby
anthropic = Anthropic::Client.new
message = anthropic.messages.create(
  max_tokens: 1024,
  messages: [{role: "user", content: "Hello, Claude"}],
  model: Anthropic::Model::CLAUDE_OPUS_5_6
)

puts(message.to_json)
puts(message.to_yaml)
```